**Q: If there's no data for part of my growth-pulse report, I assume Claude still prints the heading with nothing under it so the layout stays the same each time?**

No, it is told to do the opposite. The output template for the growth-pulse skill, in Anthropic's Small Business plugin, instructs Claude: "Omit any section with no data. Never print an empty header." A section with nothing to report, such as "What's working", is dropped entirely, heading included. A related rule applies when the gap comes from an unavailable data source: Claude must not let that source remove a section silently, and names the missing source at the bottom of the report.